A bakery owner named Tomasz is weighing whether to keep a loyalty offer. His staff have strong feelings either way, and he would prefer to see some arithmetic before the argument starts again.

One plugin in the Claude marketplace is pitched at that order of events. The listing for "What If the Odds-Maker Built This", by Lex from SigmaStudioz, describes its purpose as to "run the numbers before the opinion". It then names four things the plugin covers: expected value, break-even, how much the sample can tell, and the one variable that flips the decision.

For Tomasz, those map onto four questions: what the offer is worth on average, where it pays for itself, whether his data is enough to judge by, and which single input would reverse the answer. The description is the listing's own claim. To try it, he can use the page's "Add to Claude" link.